# Worked Example: Repairing a Zoom Chatbot Message

A developer's Zoom Team Chat bot has a Bot JID, the identifier it sends as `robot_jid`, yet its messages never show up. The Team Chat troubleshooting guide in the Zoom plugin for Claude (Anthropic's knowledge-work-plugins repository) gives the checks.

**Identity.** When a Bot JID exists but nothing sends, the guide blames a malformed JID or an environment mismatch. The developer confirms the form `v1abc123xyz@xmpp.zoom.us`, uses the Development Bot JID while testing, and checks that the Account ID is the bot's own account.

**Addressing and format.** The guide names three common reasons for missing messages: a wrong `to_jid`, an absent `account_id`, and a bad content format. The recipient should be the `toJid` from the webhook payload, and `account_id` is required for chatbot messages:

```javascript
{
  "account_id": process.env.ZOOM_ACCOUNT_ID,
  "robot_jid": process.env.ZOOM_BOT_JID,
  "to_jid": toJid
}
```

The developer had also sent a bare `{ "text": "Hello" }`, which is wrong. The text belongs inside `content.body`:

```javascript
{
  "content": {
    "body": [
      { "type": "message", "text": "Hello" }
    ]
  }
}
```

**Length and characters.** Messages now appear, but a long one arrives garbled. Special characters or going past the 4096-character limit cause this, so the text is cleaned first:

```javascript
function sanitizeMessage(message) {
  return message
    .trim()
    .replace(/[\x00-\x1F\x7F]/g, '')
    .substring(0, 4096);
}
```

**Buttons.** Finally a button shows but cannot be clicked, because its item in the `"type": "actions"` block has `text` and no `value`. Writing `{ "text": "Click Me", "value": "clicked" }` supplies the missing field.